**A Claude Code mod is supposed to show me a picture, but all I get is a dim line of text. Can I force the image?**

That dim line is the `alt` text of the mod's `Image` element. If your terminal draws kitty graphics protocol images with Unicode placeholders and you still see only the `alt` text, set `CLAUDE_CODE_FORCE_TERMINAL_IMAGES` to `1`:

```bash
export CLAUDE_CODE_FORCE_TERMINAL_IMAGES=1
claude
```

Claude Code then draws mod `Image` elements as pictures. Confirm the terminal's capability first, Unicode placeholders included, since that is the condition the variable is meant for. There are also environments where it shouldn't be set, so avoid treating it as a default for every terminal.